An operations lead at a logistics company is retiring an old warehouse system. Months ago, someone gave Claude Tag a credential in a Bundle so it could reach that system's hosts, and she now wants that access gone, removed by her cleanup script.

The Claude API has a beta organization endpoint for this, Delete Bundle Credential:

```
DELETE /v1/organizations/claude_tag/bundles/{bundle_id}/credentials/{credential_id}
```

One call removes the credential from the Bundle and, along with it, the access to hosts that the credential gave. The path names both the Bundle and the credential, so the script has to know each identifier. She should confirm them before running anything, because a deletion cannot be undone. Deleting also leaves the secret itself valid at the service, since the endpoint does not revoke it there.